`channel_binding=require` has to be deleted from a database connection string when the login uses a token or any other method besides a SCRAM password. It's one of two security-related parameters to check when upgrading self-hosted Claude Managed Agents from any release. The other is `ssl`: configure TLS with the `sslmode` parameter instead. A server whose strings break either rule doesn't start.